**Send Events and sandbox startup on Amazon Bedrock**

Send Events is the endpoint that sends events to a session in the beta Managed Agents API on Amazon Bedrock. It also has a side effect: when the session has no sandbox running, the request tries to start one. The exception is a request that holds only `user.interrupt` events, which makes no such attempt.

```
POST /anthropic/v1/sessions/{session_id}/events
```